The "Which tools" decision in Claude Academy's nonprofit AI use policy tutorial tells staff what to work in. It directs them to the organization's Claude account rather than personal AI accounts. It names the connectors and skills that are on and tells staff to use them, since that is where most of the time savings are. It also says whether memory is on. In the example for the fictional Riverbend Community Services, Google Drive and Gmail are connected and encouraged, Salesforce is "not yet," and staff ask the policy owner before connecting anything else.